Reading her gateway's logs, an API developer named Ingrid sees something odd: Claude's `POST` requests carry a token, while its `GET` requests to the same host arrive with none and get rejected.

Her gateway is a federated connection in Claude Tag's federated agent access, and the likely cause is an allowed domain entry that also covers the host, including through a wildcard or a `*` entry. A domain entry attaches no credential. Agent Proxy, which handles Claude's outgoing requests, uses the entry instead of the connection for the requests it allows when the entry applies at a narrower scope, or at the same scope and was added first. Other kinds of request to that host can still work, which fits her logs. With AWS or Google Cloud, the symptom is a refusal for lacking valid credentials. Ingrid removes the entry or changes it to stop covering the connection's hosts.